Consider a nightly job whose output nobody reads until later. No person is blocked on it, so results that land any time within 24 hours do no harm, and accepting that window halves the price of all its tokens, the cached ones as well. A reply to a user who is waiting is different and keeps the interactive path. The route on Claude Platform that gives the 50% discount to the first kind of request is the Batch API.